Firmware for smart irrigation valves is what this engineer writes all day, and his machine has no Python or JavaScript project on it. A manager asks whether Claude could produce a slide deck for distributors, and he doesn't want to set up a library for a one-time trial.

He can skip it. The feature to try is Agent Skills in the Claude API, which include a pre-built PowerPoint Skill (`pptx`) that creates and edits presentations. Getting started calls for either a client SDK for the developer's language or two command-line tools, `curl` and `jq`.

The remaining prerequisites are the same on both routes: basic familiarity with making API requests, a Claude Console account from platform.claude.com, and a way to authenticate. One option is an API key exported in the shell:

```bash
export ANTHROPIC_API_KEY="sk-ant-..."
```